# Worked example: moving a thinking-off request to Claude Mythos Preview

A team runs a summarizer on Claude Haiku 5.5 through the Claude API. An early version of its JSON request body carried this setting:

```json
"thinking": {"type": "disabled", "budget_tokens": 2000}
```

The API answered with a 400 `invalid_request_error` that follows the pattern `thinking.{type}.{field}: Extra inputs are not permitted`. That error appears whenever `budget_tokens`, `display` or `block_binding` accompanies `"disabled"` or `"between_tools"`. The team removed the extra field and sent the type by itself, at `high` effort or lower:

```json
"thinking": {"type": "disabled"}
```

Later the team pointed the same request at Claude Mythos Preview and received another 400 `invalid_request_error`:

```text
"thinking.type.disabled" is not supported for this model. Thinking defaults to adaptive mode when not specified; use "thinking.type.enabled" with "budget_tokens" for extended thinking.
```

This time the object had the right shape, but the model doesn't accept the value. Claude Mythos Preview always thinks and has no off setting. Since the team wanted little thinking, it deleted the `thinking` parameter and lowered the effort level, which is set in `output_config.effort`:

```json
"output_config": {"effort": "low"}
```

With `thinking` absent, Claude Mythos Preview runs in adaptive mode. Had the team wanted extended thinking, it would have sent `budget_tokens` with the type `"enabled"`.